A company sells an AI contract-drafting product built on Claude Platform, and one of its business customers wants to use its own storage bucket and its own key. The developer assigned to the account assumed that connecting the bucket would finish the job.

This arrangement is a customer-held bucket and key with Enterprise Frontier Safeguards (EFS). Setup covers three things: the bucket, the key, and the linked workspace, which is a workspace tied to one customer's user profile.

An existing linked workspace on Legacy zero data retention (Legacy ZDR) can't have EFS turned on, so create a new linked workspace and move the customer's traffic there. Otherwise, use the Admin API to attach the bucket, turning off Anthropic Human Review in the same request, then attach any key in that request or a later one. If the customer uses a key, send nothing through the workspace, even a test request, until it's attached.